At a logistics startup, Femi finds that some Linear issues mix several kinds of work. He wants the agent that receives the mention to coordinate other agents.

The Multiagent extension of the Linear × Claude Managed Agents bridge (anthropics/claude-quickstarts, `managed-agents/linear`) sets up a coordinator with a roster of subagents. Femi adds another agent file, `agents/<name>.md`, and lists it in `agents/linear-assistant.md`:

```yaml
multiagent: {type: coordinator, agents: [./<other>.md]}
```

Here `./<other>.md` is the path to the subagent's file. When he runs `ant apply`, the `ant` CLI resolves that path and pins the version. A new agent file is created and recorded in `claude-lock.json` when its directory is named in the apply command.